**A Go service adopts the computer use toolset: which client does it call?**

The standard one. A Go program that drove a desktop through Claude's earlier computer use tool sent its Messages API requests through the SDK's beta namespace and listed the header in `Betas`. Both habits end with the upgrade. Teams working in other languages delete the equivalent setting: `Betas` again in C#, `.addBeta()` in Java, `.add_beta()` in Rust, and `betas` elsewhere. The version that makes this cleanup part of the job is `computer_toolset_20260801`, whose `tools` entry is sent with no computer use beta header.